**Investigating asset movement discrepancies in TRES Finance**

Filtering on Safety Check = False is how discrepancies are investigated in the TRES Finance export that follows token quantities through Open Balance, Inflows, Outflows, Fees, Internal Transfers and Close Balance. Safety Check is a boolean column among the 19 in raw_data, and an Overview tab completes the workbook. Month-end reconciliation, treasury reporting and asset movement deliverables for auditors rely on the same export. The tres-report-advisor skill for Claude Code catalogs it under Reconciliation Reports as Asset Roll Forward, API type `ASSET_ROLL_FORWARD`.